What is available for a part decides how it gets modelled for a quote. A drawing leads to path C2. A STEP file leads to C1, where the file is imported and read, nothing is generated, and the import counts as unverified. Text specs alone lead to A, with each dimension tagged `from_text` and a rough-order-of-magnitude (ROM) figure as the limit, never a firm quote. A different prior part's model leads to B: changed per the drawing, saved as new, never overwritten, with C2 as fallback when it is missing. These are the four paths in step 7 of Claude for Manufacturing's `rfq-to-quote` skill from Anthropic.